`stop_reason: "max_tokens"` on a Claude API response signals that output reached the limit set in `max_tokens` (`maxTokens` in Java and PHP, `MaxTokens` in C# and Go). With adaptive thinking, available on Claude 4.6 and later models and Claude Mythos Preview, that limit is shared by the model's thinking and its response text, so it has to be large enough for both. Two remedies exist: raise the limit, or lower the effort level that controls thinking depth.